Every new capability in a greenhouse-management assistant costs its developer the same plumbing. She sends a request to the Claude API, checks whether Claude asked for `read_soil_moisture` or `open_vent`, runs the matching Python function, sends the output back, and decides whether another round is needed.

The tool runner, a beta feature of the Python SDK, performs that cycle, known as the agentic loop. It calls the API, detects tool use requests, executes her functions and feeds the results back to Claude. It repeats those steps until Claude stops calling tools, and the last message it yields is the final response. In Python, the tool schemas are generated from the function signatures.

She would still write the loop herself if vent changes needed a person's approval, custom logging or conditional execution, or if she used async tools, which the runner doesn't support.